Trace data for a genealogy research assistant travels through a slow chain of proxies to a server in the founder's office. The Claude Console keeps reporting timeouts, even though the server replies to everything eventually.

The Claude API sets firm deadlines when it delivers OpenTelemetry spans (records of model requests and tool uses) to an OTLP endpoint. For each request, the endpoint has 5 seconds to complete the TLS handshake and 5 seconds to send the response headers. The delivery as a whole times out after 10 seconds. That total includes any resend, such as the uncompressed copy that follows when an endpoint rejects a gzip request with `400`, `406`, `415` or `422`.

Measure handshake time and time to response headers separately, and bring each under 5 seconds. Timed-out deliveries are retried later, but only a limited number of times.